**Q: With skill-creator, what is Claude supposed to be doing while the test prompts are running?**

It is supposed to be working on the quantitative evals, the measurable checks used to judge the skill's results. Anthropic's `skill-creator` skill, in the anthropics/claude-plugins-official repository, tells Claude to use the time while runs happen in the background to draft some quantitative evals if there aren't any yet. When evals already exist, Claude can use them as they are or modify them if it feels something needs to change.

Either way, an explanation follows. Claude walks the user through the evals it drafted or, if they already existed, explains the existing ones.